Six months of production logs sit in a data warehouse at an auction house, and the developer of its Claude-powered lot-description writer plans to average their token counts to budget an upcoming eval, meaning a set of test inputs run through the app and graded.

That shortcut is unreliable for apps on the Claude API. Estimates drawn from historical logs or dataset medians are routinely 2-4× off, since they miss the mode flags, cache state, agentic turn count and retries of the eval as it actually runs.

The projection should come from a pilot, a small run on a handful of cases through the real runner. Each pilot row records a `usage` field, and those recorded values are the only input to the cost estimate. If `usage` is missing or zero on a pilot row, the developer fixes the runner first, because the field usually can't be reconstructed after the full run.